**Decision guide: accounts, health checks and cached results**

API Connections - Automations.app, a Claude marketplace plugin from Automations.app, has three skills whose descriptions mention accounts. The question at hand decides which one applies.

**If the question is "which accounts may this workspace report on?"**
Use `api-account-permission-planning`. It designs workspace-to-account/property authorization for API reports, which is the mapping from a workspace to the accounts or properties that it may use. It also designs multi-account selection and immediate revocation checks.

**If the question is "is this connection reaching the right account and returning data?"**
Use `api-connection-validation`. It designs a health check, a test of whether an API connection works. The check is bounded and read-only. It confirms the account's identity, the approved scopes (the permissions granted to the connection), the selected resources and a real data response.

**If the question is "can this report reuse stored results, and are they current?"**
Use `api-cache-and-freshness`. It designs scoped caching for API reports, along with fresh retrieval, labeling of stale results and invalidation of cached ones. The design is meant to work without cross-account leaks.

| Concern about accounts | Skill |
|---|---|
| Authorizing and selecting them | `api-account-permission-planning` |
| Verifying account identity | `api-connection-validation` |
| Keeping cached data from leaking between them | `api-cache-and-freshness` |

A team that builds one report over several accounts could face all three questions. In each case the skill's stated job is to design something: an authorization scheme, a health check or a caching approach.